**Summarizing at 150,000 tokens while keeping the numbers**

A research agent on the Claude API needs its history summarized once input passes 150,000 tokens, without losing lifespan figures, effect sizes or its record of which documents remain unread. The threshold goes in an `input_tokens` trigger and the preservation rules go in a custom prompt, which fully replaces the default one. Both belong to a single entry in `context_management`, the `compact_20260112` edit, shown here in Python:

```python
context_management={"edits": [{
    "type": "compact_20260112",
    "trigger": {"type": "input_tokens", "value": 150_000},
    "instructions": "Summarize this research agent transcript. Preserve every quantitative lifespan figure and effect size with its source organism, and note which documents have been read and which remain. Wrap the summary in <summary></summary>.",
}]}
```